The `portfolio-rebalance-review` skill in Anthropic's Claude for Financial Advisors plugin begins its data step with a disambiguation rule, one that every other skill in the plugin shares. Claude is to confirm which household is meant before pulling anything. If a name search returns more than one match, Claude shows the advisor the candidates and asks which one before proceeding. The skill states the limit directly: "Never proceed on a name match alone."